Developers at an online retailer complain that most of the wait for a new Claude Code session goes to downloading their huge monorepo, `acme/api`, from scratch. The build engineer wants sessions to begin with the code already on disk.

A pre-warmed checkout solves this in Claude Code self-hosted environments, the public beta on Team and Enterprise plans where runners inside your network execute cloud sessions. For large repositories the clone can dominate session startup. A runner with no `checkout` hook keeps one canonical clone per repository at `<base-dir>/<repo-owner>/<repo>` and reuses it across sessions, so the engineer supplies a clone at that exact path and the cold clone is skipped.

With `--base-dir /workspace`, the clone belongs here:

```
/workspace/acme/api
```

Starting the runner with `--log-level debug` confirms the setup: it logs `Prefetched repo found at` followed by the clone's path once a session starts on the repository.